Half of Mei's tools are Python functions she wrote for her logistics agent. The rest come from a program another team maintains, which only runs as its own executable. She assumed she had to pick one style and was about to wrap her own functions in a separate program just to match.

That step isn't needed, because the Claude Agent SDK for Python accepts both kinds of MCP server at once. An in-process SDK MCP server runs inside her application, and an external one runs as a subprocess. Both go in the same `mcp_servers` dict of `ClaudeAgentOptions`, each under its own name:

```python
options = ClaudeAgentOptions(
    mcp_servers={
        "internal": sdk_server,      # In-process SDK server
        "external": {                # External subprocess server
            "type": "stdio",
            "command": "external-server"
        }
    }
)
```

Here `sdk_server` is the object returned by `create_sdk_mcp_server`, while the external entry is a dict giving the `stdio` type and the command.